When stability is critical, as in a production Zoom App, the lowest-risk choice is to write the SDK version with no prefix, `"0.16.26"`, which the Zoom plugin's zoom-apps-sdk migration guide calls exact pinning. Most apps are served by a tilde, `"~0.16.26"`, the patch strategy, rated low risk. During active development a caret, `"^0.16.26"`, gives the minor strategy at medium risk. All three apply to the `@zoom/appssdk` entry in package.json, and the guide is part of the partner-built Zoom plugin in anthropics/knowledge-work-plugins.